**Q: I'm new to Claude Managed Agents. When my endpoint gets `session.status_idled`, does that mean the agent has finished the job?**

Not necessarily. The `session.status_idled` webhook says that the agent has stopped and is waiting. It may be awaiting input of three kinds: approval for a tool call, the result of a custom tool, or the next message. The same webhook fires when the session pauses because it reached its session budget. A handler that assumes "done" would mishandle a pending approval or a budget pause.

One caveat applies if you use async tools: `session.status_idled` might not fire for a call that waits on you, so don't rely on it as your only signal for those calls. The end of a session arrives as a different type, `session.status_terminated`.